**I'm new to Actively in Claude and want to see what an account's agent remembers and what it has decided. Which tools should I be looking at?**

The Actively plugin for Claude, which gives access to Actively AI's always-on per-account agents, has a group of tools named for each of those two things. Four tools work with agent memory: `get_agent_memory`, `get_agent_memory_sections`, `get_bulk_agent_memory` and `search_agent_memory`. Three tools cover agent decisions: `get_agent_decisions`, `get_agent_decisions_sections` and `get_bulk_agent_decisions`.

The names run in parallel, since both groups have a plain getter, a sections variant and a bulk variant. Memory has one more tool, `search_agent_memory`, and the plugin's tool list has no matching search tool for decisions. Together these seven account for just over half of the plugin's 13 tools.